A lab technician named Tomasz has written a small Python program that queries a database on his own machine. He wants a Claude Code plugin to run it and pass it a database address and a key.

His case fits stdio, one of the Model Context Protocol (MCP) server types described by the mcp-integration skill in the plugin-dev plugin (anthropics/claude-plugins-official). According to the skill's quick reference, stdio uses a process as its transport, is best for local tools and custom servers, and authenticates with environment variables. Claude Code spawns the server as a child process, communicates with it over stdin/stdout, and the process terminates when Claude Code exits.

Tomasz passes his values through the `env` block:

```json
{
  "command": "python",
  "args": ["-m", "my_mcp_server"],
  "env": {
    "DATABASE_URL": "${DB_URL}",
    "API_KEY": "${API_KEY}",
    "LOG_LEVEL": "info"
  }
}
```